The owner of a small bakery is preparing a pitch for a wholesale buyer. She has plenty to say but no order to say it in, she has no feel for how slides should look, and she expects to rewrite her wording several times.

SlidesGPT, a plugin in the Claude marketplace that generates presentations with AI, lists a feature for each of those three problems. According to its listing, it can generate a structure and outline for a presentation, which gives her points an order. The listing also says users can choose layouts and themes, so she can decide the look by picking. For the rewriting, it names refining slide content in a chat-based conversation, meaning she would ask for changes to the slides' content through chat messages.